Updating Anthropic's claude-for-legal law-student plugin does not wipe the student's practice profile. The plugin splits its storage in two. Study output such as flashcard decks, IRAC session feedback, writing feedback and exam forecasts goes in the working directory. The profile alone sits apart under the plugin config folder, and its full path is `~/.claude/plugins/config/claude-for-legal/law-student/CLAUDE.md`.